**A new thread for each new Claude Tag task**

A new thread in Claude Tag (Claude in Slack) starts a fresh session, and each new task should have one. The fresh session begins with full room for the work. It picks up any configuration changes made since the old thread began. It also keeps each piece of work reviewable on its own. A thread that accumulates many tasks eventually grows past what one session can hold. Follow-ups on an existing task are the exception and stay in their thread.